**Q: I've got notes for Claude Code in a couple of places, some personal and some for the project, and honestly I've lost track of where they all live. Do I have to go digging through folders to find and edit them?**

A: No, run `/memory` in your Claude Code session. It shows the locations of memory files across the user and project scopes, and it offers to open each one in your editor. The same command gives you access to saved memories and to the toggle for auto memory.

It works well as a follow-up to `/context`. That command breaks down everything in the current session's context window, with memory files as one category, and `/memory` is the dedicated command for detail on that category.